Wen, a backend developer on an Ultra plan, wants Claude to look over code kept in her team's GitHub repository. She clicks through the options around the message box looking for the way to pull it into the conversation, finds nothing that works, and starts to suspect a broken setup on her side.

Her setup isn't the cause. Wen's account has moved to the new Claude experience that merges Claude Cowork and chat, and Add from GitHub isn't supported there; it is one of the current limitations. Going back isn't an option either: on Pro, Max, and Ultra plans, an account that has the new experience can't switch back to separate "Chat" and "Cowork" options. On Team and Enterprise plans, the merged experience is present where Chat and Cowork unified is turned on.